The advisor tool's definition takes about 1,000 prompt tokens in each Claude API request that includes the tool, which is a beta feature. That cost applies even when the executor, the model running the task, never consults the advisor. With prompt caching, a multi-turn agent loop pays for the definition at the cache-read price after the first request, so the overhead matters most for short, single-request tasks.